**Rollout checklist: Claude Code 2.1.311 and 2.1.312 in an organization**

This checklist covers three areas to confirm when an organization moves its developers to these Claude Code versions.

**Which claim identifies a person?**
An id_token carries claims, and `sub` is one of them. To have the Claude apps gateway identify people by a different claim, use `oidc.user_id_claim`, which 2.1.312 added to the gateway. An organization on Microsoft Entra ID can, for instance, choose `oid`.

**Is VS Code's telemetry setting off on developer machines?**
If it is, the VS Code extension starts Claude Code sessions with `DISABLE_TELEMETRY` set, a change made in 2.1.311. Three effects follow for those sessions:

- They send no usage metrics.
- They send no error reports.
- They fetch no feature flags.

**Do prompt and agent hooks fit the new limits?**
Version 2.1.312 capped how many of these hooks run together. The rules are as follows:

- At most 24 run at a time per session, with sub-agents included in the count.
- At most 12 more may run, drawn from those that have waited longer than their event's timeout.
- A `timeout` of less than 1 second counts as 1 second.